After lunch, a technical writer starts a fresh Claude Code session and looks for the morning's chart of context use above the prompt. He hoped to compare it with the afternoon's work, but the earlier bars are gone.

He is using Token Weather, a Claude Code mod shared in the anthropics/claude-code-playground repository. Its chart covers the last 12 turns, and its README lists a limitation: the history resets when the session starts, or when the plugin reloads. Readings from the morning do not carry into the new session, and a reload of the plugin clears the chart in the same way.

The band still appears straight away, because the mod's `session.start` hook takes a first reading before the first turn. The chart then builds again as the `turn.complete` hook adds a reading after each main-loop turn.